**`resume_session_at` (Claude Agent SDK for Python)**

`resume_session_at` is a `ClaudeAgentOptions` field of type `str | None` (default `None`) that takes a message UUID. When resuming, the conversation is loaded only up to and including that message. It works together with `resume`, which names the session, and is usually paired with `fork_session` to branch from an earlier point. It requires Python Agent SDK 0.2.137 or later.

```python
from claude_agent_sdk import ClaudeAgentOptions

options = ClaudeAgentOptions(
    resume=session_id,
    resume_session_at=message_uuid,
    fork_session=True,
)
```